Who picks the moment when a Claude conversation's older turns get summarized? If the Claude API picks it, acting once input tokens hit a trigger that the developer configured, the approach is compaction at a token threshold. If the developer picks it by sending a request to the API, the approach is compaction on demand. Those two are beta features. The developer also controls timing in the third approach, a summarizer that the developer builds and runs.